**I've written backend services for years but never an MCP server. What does building one for a Claude plugin involve, and how do I try it out?**

The work has three parts: implement the server, set up authentication so it works for Claude's clients, and test it against Claude. For that testing, you can add your server to Claude as a custom connector before you publish. You need the server only if the plugin has to reach your product or data, and the plugin's MCP connector is what points at it. If your server is a local one, you also have the option of packaging it as a desktop extension.